**Q: Whether accrued PTO has to be paid out depends on the jurisdiction. Is that how wage-hour-qa treats it too?**

Yes. According to the wage-hour-qa skill in the employment-legal plugin (anthropics/claude-for-legal), PTO payout requirements are jurisdiction-specific and fall into different patterns: some jurisdictions require payout, some leave it to policy, and some depend on how the accrual plan is designed. When asked "Do we have to pay out accrued PTO?", Claude is told to research the applicable state rule and any carve-out for accrual-cap or use-it-or-lose-it policies. PTO payout is also on the skill's list of topics where Claude should verify that the rule is current.